Plain text, PDF, and custom content are the three document types that the Claude API accepts for citations, the feature that links each claim in a response to the passage supporting it. Each one is sent as a `document` content block in a Messages API request. A document can be provided directly in the message, as base64 data, as text, or as a URL. It can also be uploaded beforehand through the Files API and referenced by its `file_id`.